Apps made with Claude's "Install as app" feature, which turns artifacts into Mac and Windows apps, can each use Claude and the user's connectors. An installed app updates automatically when its underlying artifact is edited. Anthropic says this simplifies the process of building and maintaining apps for both knowledge workers and developers. Any requests that the app makes to Claude count toward the usage limits of the user's plan.